**Q: Who bumps the version number in anthropic-sdk-typescript?**

Release automation writes it, and the repository's `CLAUDE.md` contributor guide says not to edit it by hand. The details depend on whether `.version-manifest.json` exists.

Where it does, PRs add changelog entries as files in `.changelog/`, and a maintainer sets the next release's version by adding the file `.changelog/version`. That file holds one line, a version higher than the current one, such as:

```
2.0.0
```

Without the manifest, automation writes `CHANGELOG.md` and the version files from the commit subjects. A manual edit in that setup is overwritten or conflicts with the release PR.